Owen is filling in a form to connect his fire department's equipment inventory service to Claude. One field asks what access the sign-in should request, and a colleague suggests pasting `Mail.Read` because it appears in another app registration.

He should decline. In Claude for Government, a connector links Claude to a service's MCP server, and with **OAuth (pre-registered app)** authentication members sign in through an app registered ahead of time. The scope to enter is the one that the server's own API expects, for example an `api://` scope for an app registered in Owen's tenant. `Mail.Read` is a Microsoft Graph scope, and Graph scopes of that kind would give the connector's server access to members' Microsoft 365 data. Owen looks up the `api://` scope for the inventory service's app and enters it.